**Q: When I write a task for an agent in the Claude Agent SDK, do I have to spell out in the text which tool to use at each step? I assumed I'd need to script "first read, then search" myself.**

No. A `query` call in the Claude Agent SDK takes two inputs. The `prompt` states what you want done, and `options` holds the agent's configuration. From the task described in the prompt, Claude works out which tools it needs, so you describe the goal and leave tool choice to it. This TypeScript example names no tools in the prompt, while settings such as pre-approved tools go in `options`:

```typescript
import { query } from "@anthropic-ai/claude-agent-sdk";

for await (const message of query({
  prompt: "Review utils.py for bugs that would cause crashes. Fix any issues you find.",
  options: {
    allowedTools: ["Read", "Glob"],
    permissionMode: "acceptEdits"
  }
})) {
  console.log(message);
}
```